**Creating, renaming and inspecting Linear cycles**

Linear cycles are usually auto-created, but one can be made by passing a team ID, start, end and name to `cycleCreate`. Renaming a cycle or changing its dates is the job of `cycleUpdate`. For a report on a cycle, the key fields include `number`, `startsAt`, `endsAt`, `completedAt`, `progress`, `scopeHistory`, `completedScopeHistory`, `issueCountHistory`, `issues` and `uncompletedIssuesUponClose`, read through `cycle(id)` or the list `cycles(filter, first)`. The linear-api skill in Anthropic's claude-tag-plugins repository describes these parts of Linear's GraphQL API.

```graphql
cycleCreate(input: {teamId, startsAt, endsAt, name})
cycleUpdate(id, input)
```